**Our report generator is capped at four minutes from when we receive the request. Does that fit when Claude's script is the caller?**

That cap is too loose. In programmatic tool calling on the Claude API (code execution tool `code_execution_20260120` or later), Claude's code pauses while it waits for your tool result, and the pending call times out after about 4 minutes. The clock starts when the code makes the call, which is before the paused response reaches you, so your client has less than about 4 minutes.

Once the time runs out, the pending call raises a `TimeoutError` inside Claude's code. Set your cap lower, and don't use the paused response's `expires_at` timestamp as the deadline, since it falls after the timeout.